**Context editing versus compaction as partners for the memory tool**

Context editing and compaction are two Claude API features for managing long-running conversations, and the memory tool can be paired with either one. Context editing is selective: it clears specific tool results on the client. Compaction is broad: once the conversation nears the context window limit, it automatically summarizes the whole conversation on the server. The memory tool itself gives Claude a directory of files, `/memories`, that persists across conversations in storage that the application controls.